**Someone on my team mentioned Asana's "Work Graph" when we were talking about AI. What is that, and why would an AI need it?**

The Asana Work Graph is Asana's proprietary data model. Anthropic's customer story on Asana describes it as capturing work-related relationships, context and information across an entire organization. Its role for AI is to supply structure: according to the story, the Work Graph provides the structure that allows AI to access the context needed to surface reliable, accurate insights. Asana integrated Claude, Anthropic's model, into the Work Graph, pairing Claude's capabilities with the data model's understanding of organizational relationships and processes.